**`client.beta.files` from the August 27, 2026 SDK releases**

`client.beta.files` is the beta-namespace client for the Files API in the Claude SDKs. Starting with Python SDK 1.2.0, TypeScript SDK 0.122.0, Go SDK 1.68.0, Java SDK 2.59.0, Ruby SDK 1.67.0, and C# SDK 12.44.0, it stopped sending the `files-api-2025-04-14` beta header and began returning the same shapes as `client.files`. One exception applies: a request that still sends the header continues to receive the beta shapes.